**Questions and answers about listener-creator**

*What is it, and where is it found?* Listener-creator is a skill in the Email Agent Demo, stored at `email-agent/agent/.claude/skills/listener-creator/SKILL.md` in Anthropic's claude-agent-sdk-demos GitHub repository. It creates listeners: TypeScript files that monitor email events and execute custom logic once conditions are satisfied.

*Can the demo be run in production?* No. Anthropic states that the Email Agent Demo is for local development only and should not be deployed to production or used at scale.

*Which tools does the skill allow?* The `allowed-tools` line in its frontmatter lists Write, Edit, Read and Glob.

*What can trigger a listener?* There are six event types. `email_received` fires when new mail arrives and is the most common. The others are `email_sent`, `email_starred`, `email_archived`, `email_labeled` and `scheduled_time`. The last is cron-based and needs scheduler setup.

*Where is the trigger declared?* It goes in the `event` field of the exported `config`, an object of type `ListenerConfig`. Alongside it sit `id`, a unique and descriptive identifier; `name`, a human-readable label for the UI; an optional `description`; and `enabled`, which the template sets to `true` so that the listener starts enabled.

*What can a listener do to a message?* Through `ListenerContext`, the object passed to its handler function, it can call `archiveEmail`, `starEmail`, `unstarEmail`, `markAsRead` or `markAsUnread` with an email ID. Labels are changed with `addLabel` and `removeLabel`, each given the email ID plus a label name, as in `context.addLabel(emailId, "label-name")`.